A Messages API conversation can continue uninterrupted after earlier turns were edited, even where preserved thinking would return an error: any account on Claude Mythos 5.2 or Claude Fable 5.2, and accounts from August 31, 2026 (00:00 UTC) onward on Claude Haiku 5.5, Claude Sonnet 5.5, Claude Opus 5.5, or Claude Fable 5.1. The model loses sight of the affected encrypted reasoning records, the API response names those it removed, and output tokens can increase significantly. Developers get this behavior by opting in to drop the affected thinking blocks, a temporary measure while they update the integration.